Starting a session is how you test a self-hosted Claude Managed Agents deployment after restoring its database from a backup. In that session, ask the agent to run a command. The result decides what happens to the clients that you stopped for the restore. If the command runs, start them again. If it doesn't, keep them stopped and troubleshoot the deployment.